An analyst at a consultancy has a deadline tonight, and Claude Code says "Your organization has disabled Claude subscription access for Claude Code". She messages the IT lead, who opens the admin settings, looks around, and replies that he can't find any switch for it.

Each of them has a next step. The analyst did the right thing by asking her admin to enable Claude Code access for the organization. Her other option is to authenticate with a Console API key instead of her subscription.

The IT lead, as an admin who sees no option to enable access, should contact Anthropic support at support.claude.com. Neither of them can fix it from the analyst's machine, because local settings, environment variables, and CLI flags can't turn subscription access back on.